**`NO_COLOR` in the MCP Inspector CLI and `mcpdo`**

`NO_COLOR`, when set to any non-empty value, turns off ANSI styling in human-readable output from the MCP Inspector's CLI client and from `mcpdo`, the separate experimental connection client. For `mcpdo`, this covers all `--format text` output and has the same effect as `--plain`. For the CLI, it covers the sign-in prompt written to stderr.

```bash
NO_COLOR=1 mcp-inspector --cli node build/index.js --method tools/list
```